# Migration note: retiring a prototype that runs Claude's code locally

**Current state.** Our reporting prototype implements programmatic tool calling (Claude writing code that calls our tools) through client-side direct execution. We give Claude a code execution tool, describe the available functions, and run the returned code locally where those functions live. That took little re-architecting and gave us full control over environment and instructions. It also means untrusted code executes with no sandbox, and tool calls are a possible path for code injection.

**Option A: self-managed sandbox.** Nothing changes from Claude's perspective, but the code moves into a sandboxed container with restrictions such as no network egress. Our tools reach external resources, so we would need a protocol for executing those calls outside the sandbox. We would get safe execution on our own infrastructure and keep full control of the environment, at the price of a complex build, ongoing maintenance, and ownership of both infrastructure and inter-process communication. This option is meant for cases where security is critical and the managed solution doesn't meet requirements.

**Option B: Anthropic-managed execution.** This is sandboxed execution operated by Anthropic, with an opinionated Python environment tuned for Claude. Anthropic takes on container management, code execution and secure tool call communication. It is safe and secure by default, and a tool definition enables it.

**Decision.** Option B. We use Claude Opus 5.6 on the Claude API, a supported pairing, and have no need for our own execution environment. We will use code execution tool version `code_execution_20260120` or later.

**Noted.** The managed feature uses the code execution sandbox containers, whose data, including execution artifacts and outputs, is kept for up to 30 days.